A retired carpenter is undecided between buying a newly built home in France and buying a plot of land. He wants to look through both kinds of offer, check the ones that interest him, and then be put in touch with someone.

For this, the M2Immo plugin for Claude includes a skill called consulter-le-catalogue. Its French description reads: "Rechercher, comparer et vérifier des logements neufs et terrains en France dans le catalogue M2Immoneuf, jusqu'à la mise en relation client." In English, the skill searches, compares and checks new-build homes and land in France within the M2Immoneuf catalogue, and it goes as far as putting the client in contact. Since it covers both homes and land, the carpenter can use the same skill for either option, from the first search to the contact step.